**Q: Session 404 in the Compliance API. Next call?**

Call the list endpoint for that kind of session:

```text
GET /v1/compliance/apps/sessions/local
GET /v1/compliance/apps/sessions/remote
```

The first confirms IDs of local sessions, which run on users' machines. The second confirms IDs of remote sessions, which run in the cloud, and shows their `status`. A remote session listed as `pending` has not started, so retry after it leaves that status.

A session missing from its list has no retrievable transcript. A missing remote session was deleted. A missing local session either aged past retention or is no longer in an organization your key can read, and its ID should come off your queue. One exception: if the local list itself returns `Local sessions are not available.`, keep your queued IDs.